A tabletop game companion shows players "session lost, start over" whenever Claude's API can no longer pick up a campaign chat that it was holding. The developer has every message in his database and wants play to resume without interruption.

For message threads (beta) on the Claude Messages API, the recovery from a 404 with `error_code` `thread_not_found` is called a replay. He loads the full conversation from his own copy, including the player's newest message, and sends it as a new create request:

```json
"thread": {"type": "create"}
```

Since this is a create request, `system` and `tools` go back in, even though continue requests leave them out. The header `message-threads-2026-08-12` is still required. The response has a new `id`, and the next continue request uses it as `previous_message_id`. Before replaying he checks `error.details.error_code`, since other 404s, such as an unknown model, aren't thread errors.